# Worked example: reaching an internal MCP server from Claude

An engineer at a logistics company has built a server that speaks MCP, the open standard, and has deployed it on the company's private network. She wants Claude to connect to it and asks a colleague which Anthropic feature covers this case.

Her colleague starts by restating the request in two parts. The target is an MCP server, and its home is a network that is private to the company. He tells her that this pairing has a named feature, MCP tunnels, whose purpose is to connect Claude to MCP servers running inside an organization's private network.

She sketches the arrangement in words to check her understanding:

1. Claude is on one side of the connection.
2. Her MCP server, within the company's private network, is on the other side.
3. An MCP tunnel is what connects the two.

He agrees that the sketch is right. She then mentions that she looked for the topic among the connector pages of the Claude apps docs and found only a short notice. He explains that the material on MCP tunnels has moved and now lives in the Claude Platform docs under the title "MCP tunnels." She goes there to read about connecting Claude to her privately hosted server.